**Same job, different client**

A freelance engineer swapped the management secret for a fitness app whose organization is in the Claude Console. Her next client, an accounting firm on Claude Enterprise, wants the same work, and she wonders how much she must relearn.

The first client uses a Console Admin API key and the second an Enterprise Admin API key. Both let a program manage or report on an organization, and both are replaced in the same way: create a new key, switch the program and check that its calls succeed, then delete the old key. Two things vary. Creation follows the steps for that kind of organization; for Claude Enterprise, she chooses scopes in claude.ai, and none can be added later. Deletion happens at https://platform.claude.com/keys/admin-keys for a Console key and at https://claude.ai/admin-settings/api-access for an Enterprise key.